**Am I right that multi-agent-swarm and ralph-loop both rely on a Stop hook, just for different jobs?**

Yes. The plugin-settings reference in the plugin-dev toolkit lists a Stop hook for both of these Claude Code plugins. In multi-agent-swarm the hook sends notifications, and in ralph-loop it controls the loop.

Their settings files also change and disappear in different ways. The multi-agent-swarm plugin updates the PR number and status in `.claude/multi-agent-swarm.local.md`, and that file is deleted manually or on completion. The ralph-loop plugin updates an iteration counter in `.claude/ralph-loop.local.md`, and that file is deleted when the loop exits.